Where the Anthropic API key lives, what the container is permitted to do, and which network it runs in are the three security questions answered for the Claude Code Agent demo deployment. The key goes into AWS Secrets Manager. Permissions come from a pair of least-privilege IAM roles, one for task execution and one for the task itself. The network is the default VPC that already exists, with security groups applied. This is the security design of the CDK stack in the archived repository anthropics/riv2025-long-horizon-coding-agent-demo.